Marcus, a freelance developer, exported an Anthropic API key in his shell profile months ago for a scripting project. Now he wants to test automated code review against his client's old bugs, and he is checking whether his setup qualifies.

The feature he wants is `/eval-builder` in Claude Code, which replays `/code-review` on past pull requests. It is in public beta and works with a Claude subscription. API keys aren't supported, so Marcus has to remove the `ANTHROPIC_API_KEY` environment variable from his shell or settings, and he has to do it before he starts Claude Code. His installation also has to be Claude Code v2.1.346 or later.

One exception applies even with a subscription: `/eval-builder` isn't available to organizations that have HIPAA enabled. With those conditions and the command's other requirements met, he runs `/eval-builder` at the repository root.